Claude Platform on AWS identifies Claude Fable 5.2 by the model ID `claude-fable-5-2`. Amazon Bedrock (bedrock-runtime), the other AWS route to the same model, uses a longer ID with a prefix: `global.anthropic.claude-fable-5-2`. A model ID is the string that names the model on a given platform, so a developer working on AWS should first confirm which of these two platforms the application calls and then use the matching string.